**`paused_reason`**

`paused_reason` is a read-only attribute of the `anthropic_beta_deployment` data source in the Anthropic Terraform provider. It says why a Claude Managed Agents deployment, which is a configured instance of an agent, is paused. The attribute has two nested variants, `error` and `manual`. It is non-null exactly when the deployment's `status` is `paused`; in every other case it is null.

```text
paused_reason  (read-only)
  error
  manual
```